**Decision Guide: Which Block of FRONTEND_AESTHETICS_GUIDE.md Fits the Problem?**

`prompts/FRONTEND_AESTHETICS_GUIDE.md` is a prompt guide in `anthropics/riv2025-long-horizon-coding-agent-demo`, the GitHub repository that Anthropic built for the AWS re:Invent 2025 demo and has since archived. According to the guide, targeted prompting dramatically improves the frontends that Claude generates; it names no model version for this claim. Each of its four XML-tagged prompt blocks can be used to get more interesting frontend output, so a block can be picked by topic.

| Aspect of the design | Block |
|---|---|
| Typography | `<use_interesting_fonts>` |
| Palette and design language | `<use_interesting_themes>` |
| Motion and micro-interactions | `<use_animations>` |
| Page backgrounds | `<use_creative_backgrounds>` |

The blocks also settle several recurring choices.

**Is a common font acceptable?** The guide treats Inter, Roboto and Arial as generic choices to avoid. It wants distinctive, unique typography matched to the design context.

**Should an animation use CSS or JavaScript?** CSS-only is the favored route wherever it is possible. JavaScript is allowed when needed, on the condition that it stays concise and modern.

**Which animations deserve the effort?** The focus belongs on high-impact ones that enhance the visual experience.

**How should a background be implemented?** Priority goes to CSS-only implementations using transform/opacity, and the stated reason is performance.

**How many background elements belong on a page?** The guide's view is that several competing elements have less impact than a single sophisticated background.

Anyone adapting material from this repository should note its README's warning that the code is a starting point and "not a production-ready template", with no further updates, bug fixes or security patches to come.